During a late-night incident, a support lead published a corrected set of troubleshooting instructions for Claude directly, without going through Terraform. The next morning a colleague ran a routine apply, and the old wording was the newest version again.

That is the documented behavior of the `anthropic_skill` resource in the Anthropic Terraform provider (public beta). The resource manages a Claude skill, a directory of files with a `SKILL.md` at its root. If someone publishes a version of the skill outside Terraform, the next apply publishes the files from the Terraform configuration again.

For the correction to last, the support lead has to make it in the configuration, either in the `content` of the relevant `file` block or in the file on disk that `source` points to. Changing a file there publishes a new version on apply.